**Do we have to deploy Agent Proxy ourselves to use Claude Tag?**

Not for Anthropic-hosted environments. Agent Proxy is the Claude Tag network layer that injects credentials into Claude's outbound requests, and Anthropic runs it for every session in an Anthropic-hosted environment. An environment is the sandboxed compute configuration that a session runs in.

The similar name may be what confused you. A self-hosted Agent Proxy is a separate thing: your organization runs it in its own network, where it carries the outbound traffic of sessions in a self-hosted environment. So Anthropic operates Agent Proxy, and you operate a self-hosted Agent Proxy.